**A site opens over IPv4, yet MCP Registry verification fails**

Loading a domain in a browser over IPv4 does not rule out an addressing problem with the official Model Context Protocol (MCP) Registry, which is in preview. An IPv6 `AAAA` record aimed at an address nobody can reach is a usual culprit, and verification is unsuccessful whenever none of the domain's public addresses are reachable. Non-public hosting is no alternative: loopback, private, link-local and carrier-grade NAT ranges are deliberately refused. These requirements govern the fetch of `/.well-known/mcp-registry-auth` made during `mcp-publisher login http`.